**`$.ui.notify` returned `isSent: true` in my Claude Code mod, so the user definitely saw my message, correct?**

No. `isSent: true` means that the notification was sent, not that anyone saw it, because a terminal doesn't report whether it showed the notification.

The call resolves to `{ isSent: true, channel }` when the user's channel wrote the notification to their terminal. `channel` is the value of the `preferredNotifChannel` setting that sent it, such as `kitty` or `terminal_bell`. Check for `terminal_bell` in particular: it rings the bell and shows neither your text nor the title.

Among the four mods API calls that show text without starting a turn, `$.ui.status`, `$.ui.toast`, `$.ui.log` and `$.ui.notify`, only `$.ui.notify` answers with a result.